**Questions and answers on the reasoning behind the employment-legal setup interview**

These questions concern the cold-start-interview skill, which configures the employment-legal plugin in Anthropic's claude-for-legal repository.

*Do the first questions limit what the plugin can do?*
The skill says they do not. Part 0, "Who's using this, and what's connected", puts three quick questions ahead of the employment specifics, and the skill describes them as shaping how the plugin works rather than what it can do.

*What changes for someone who is not a lawyer?*
All features remain available: research, review, drafting and tracking. Claude is instructed to state two differences once and not repeat them on every output. Findings are presented as research for attorney review, so the user gets what was found and the questions to ask before signing instead of "GREEN — sign it". Claude also pauses before any step that carries legal consequences.

*Is that just a disclaimer?*
The skill has Claude say, "This isn't a disclaimer." It presents the framing as the plugin knowing the gap between its strengths, which are research, organization and structure, and licensed legal judgment about the user's specific situation, which a tool can't give. It adds that a few hours of a lawyer's time at the right moment usually costs less than the mistake.

*Why does it not push every practice into a standard category?*
In the skill's words, "A profile built from a forced fit is worse than a sparse profile built from what's actually true." For work such as tribal court, military justice, maritime, international arbitration, public international law, amicus-only, academic consulting or a pro bono panel, Claude builds the profile from the user's own description. It marks which template fields were filled, which were adapted and which were left empty because they don't apply.